"How much text can this model take in, and can it look at pictures?" A support assistant for a developer-tools company gets that question about Claude models every week, and it answers from a chart that someone pasted into its prompt.

Any static table of Claude models is a cached snapshot. When the answer has to be live, whether it concerns the context window (how many tokens fit in as input), the output limit, or support for a feature such as thinking, vision, effort or structured outputs, it should come from a query to the Models API. With the Python SDK, the assistant's backend can fetch the values at the moment someone asks:

```python
m = client.models.retrieve("claude-opus-4-8")
print(m.max_input_tokens)   # context window
print(m.max_tokens)         # max output tokens
if caps := m.capabilities:
    print(caps.image_input.supported)   # vision
```